Before a planned reboot, the operator of a greenhouse advisory agent shuts down its background process cleanly. The folder holding months of notes on each grower's crops vanishes, so he starts drafting a cron job to back it up.

Nothing was lost. In Claude Managed Agents (beta), those notes live in a memory store, and a self-hosted worker (the process serving sessions on your own host) holds only a local copy under `/mnt/memory/<store>/`. The worker creates one such directory per attached store at the moment it claims a session. It deletes the directories when it finishes with that session, and also when you stop the worker gracefully.

That cleanup touches the local copies alone, and the memories remain in the store. An empty spot on disk between sessions is the expected state, and the directories are created again the next time a worker claims a session with those stores attached.